**`advisor_tool_result` history survives the end of an advisor budget**

`advisor_tool_result` blocks hold the guidance that an advisor model returned through the beta advisor tool (`advisor_20260301`) in the Claude Messages API. They may remain in the message history after a conversation has spent its advisor budget. To enforce that budget, the client counts advisor calls itself and leaves the advisor tool out of `tools` once the count reaches the cap. One exception needs care: when earlier thinking blocks are sent back, removing the tool can produce a 400 error unless `prefix_mismatch_behavior` is `"drop_block"`.